A user signing in to the Claude for M365 add-in with a Claude account (the Anthropic API, or 1P, configuration) sees the `claude.ai` sign-in and approval pages in a web browser. An approval page that never finishes loading, leaving the sign-in impossible to approve, is what happens when the network blocks the pages' scripts and stylesheets at `assets-proxy.anthropic.com`. An approval that fails with a message saying the browser couldn't be verified can result from blocking the hCaptcha check at `hcaptcha.com` and `*.hcaptcha.com`. All of these domains are always required on 1P.